**I assumed `LOG_LEVEL` controls logging for every MCP Inspector client. Is that right, and where does the log go?**

No, only the TUI client (`--tui`) reads it. `LOG_LEVEL` sets the level of the TUI's `auth.log`, given as a pino level name, and it defaults to `info`. The file's directory comes from `MCP_INSPECTOR_LOG_DIR`, which defaults to `~/.mcp-inspector`, so out of the box the log is `~/.mcp-inspector/auth.log`.

```bash
MCP_INSPECTOR_LOG_DIR=/tmp/inspector-logs LOG_LEVEL=info mcp-inspector --tui
```

That command puts `auth.log` in `/tmp/inspector-logs`. Both variables are TUI-only: the MCP Inspector's web client, its CLI client and `mcpdo` (the package's separate experimental connection client) do not read either of them.